A product manager at a small sales-coaching company asks whether people can grant access to the team's app without being sent off to a browser in the middle of a call. Her engineer, Hana, needs to pick a sign-in flow.

The app is a Zoom App, a web app that runs inside the Zoom client, and two OAuth authorization flows are available to it. The zoom-apps-sdk skill in the partner-built Zoom plugin (anthropics/knowledge-work-plugins) recommends In-Client OAuth, triggered by calling `zoomSdk.authorize()`. The skill says this gives the best user experience because no browser redirect is involved. The other flow, web redirect OAuth, should be kept as a fallback for one case only: the initial install from the Marketplace. Hana therefore uses the web redirect for that first install and `zoomSdk.authorize()` otherwise.